Where an Anthropic workspace stores its data is fixed at the moment the workspace is created, and Terraform rejects any later plan that tries to change it. One region is available, "us", which is used whether or not it is written in the configuration. The Anthropic Terraform provider exposes this storage region as `data_residency.workspace_geo` on the `anthropic_workspace` resource.